Some Terraform configurations must authenticate to the Claude API with the same identity no matter what the shell or job exports. Left unpinned, the Anthropic Terraform provider follows its credential lookup order, where a stray environment variable can take priority. To have the provider block ignore every other credential around it and always use one profile, name that profile in the block with `profile`, as in `profile = "admin"`.